Where does the definition of a list go when a Word file is generated from code? A museum volunteer writing exhibit handouts in JavaScript asks this after finding nowhere obvious to describe how his bullets should look.

In the `docx` JavaScript library, lists are defined in the Document's `numbering: { config: [...] }` array. Each entry has a `reference`, which is the list's name, and a `levels` array that sets the format, marker text, alignment and indent. The `docx-js.md` tutorial in the resume-generator demo of anthropics/claude-agent-sdk-demos shows this bullet list:

```javascript
const doc = new Document({
  numbering: {
    config: [
      { reference: "bullet-list",
        levels: [{ level: 0, format: LevelFormat.BULLET, text: "•", alignment: AlignmentType.LEFT,
          style: { paragraph: { indent: { left: 720, hanging: 360 } } } }] }
    ]
  },
  sections: [{ children: [/* content */] }]
});
```

His handout paragraphs then join the list by naming the reference `"bullet-list"` at level 0 in their own `numbering` property.